**What the Claude Code ROI Measurement Guide includes**

The Claude Code ROI Measurement Guide, in anthropics/claude-code-monitoring-guide, lists five areas of content. The first is telemetry setup. Cost analysis comes second, with real usage patterns and pricing breakdowns across different plans. Productivity metrics, the third area, are key indicators for measuring developer efficiency. The fourth is a framework for calculating ROI, or return on investment, and the fifth is automated reporting.